**Four questions Windows-based teams and first-time authors ask about Agent Skills**

An Agent Skill is a `SKILL.md` instruction file, with optional reference files and scripts, that Claude loads when a task calls for it.

**Everyone here develops on Windows. Are backslashes acceptable in paths?**
No. Write `scripts/helper.py` and `reference/guide.md`, never `scripts\helper.py` or `reference\guide.md`. Forward slashes are the rule on Windows too: Unix-style paths function on every platform, and Windows-style paths produce errors on Unix systems.

**Is it helpful to list every library that could do the job?**
Generally it is not. A line such as "You can use pypdf, or pdfplumber, or PyMuPDF, or pdf2image, or..." is confusing. Offer several approaches only when that is necessary. Otherwise name one default and add an escape hatch, meaning a stated alternative for a specific case. For PDFs, pdfplumber is the default for text extraction, and pdf2image with pytesseract is the alternative for scanned documents that require OCR.

**Claude can write code, so why bundle a script?**
A pre-made utility script is more reliable than generated code and behaves consistently from one use to the next. It also saves tokens, since the code need not sit in context, and time, since nothing has to be generated.

**Is mentioning the script's filename enough?**
The instructions should state what to do with it. "Run `analyze_form.py` to extract fields" asks for execution, which is the most common case. "See `analyze_form.py` for the field extraction algorithm" asks Claude to read the file as reference, which suits complex logic. Most utility scripts should be executed, because running them is more reliable and efficient.